# Questions about sharing the prompt cache between Claude Code sessions

**I opened a second project folder. Why did its first turn miss the cache?**
The prompt cache matches the prefix, meaning the exact start of a request. Claude Code opens each conversation by stating the working directory, platform, shell, and OS version, and its system prompt includes your auto memory paths. A different directory produces a different prefix, so the cache is effectively tied to one machine and directory.

**Can two terminals in the same folder help each other?**
Yes. Parallel sessions in one directory build matching prefixes and can read each other's cache.

**I quit, committed, and started again in the same folder. Is the prefix shared?**
For sequential sessions, sharing depends on the git status snapshot that Claude Code takes at startup. Each conversation carries the branch and recent commits from its snapshot, so the prefix is shared only when the two snapshots match.

**How do I hold the cache lifetime constant while I investigate?**
Set `FORCE_PROMPT_CACHING_5M=1`. It fixes the TTL (time to live, the idle gap a cached prefix survives) at five minutes for the main conversation and for all other requests, ahead of any other TTL control, including a longer TTL in managed settings. Debugging cache behavior and comparing the two TTLs are intended uses.

**Does the default lifetime depend on billing?**
It does. With an API key, a cloud provider, or usage credits past a plan's limit, both the main conversation and all other requests default to five minutes.